**Two addresses for getting rid of an unwanted Admin API key**

To stop an old secret from working for a Claude Enterprise organization, delete its key at one of two places. On admin.claude.com, go to https://admin.claude.com/api-keys. On claude.ai, go to https://claude.ai/admin-settings/api-access and find the section named **Keys**. If you navigate claude.ai by its menus instead of by URL, look under **Organization settings** for the entry called **API**.